Pre-configured plugins are what Anthropic's guide "Deploying Claude across your organization" recommends giving champions, the early adopters leading a Claude Cowork pilot, so that they get value in their first session. The guide's reasoning is the cold-start problem. A person who opens Claude Cowork without knowing what to do closes it, whereas a person who types the command below and gets something useful in ninety seconds comes back the next day.

```
/morning-briefing
```

Anthropic's open-source plugin library covers sales, legal, finance, marketing, product, HR and more.